**Escape won't close the Claude artifact panel. Why?**

*Focus is on a header button. I press Escape and the panel stays.*

The button is the reason. When focus, the place your next key press goes, is on one of the header's buttons, Escape acts on that button instead of closing the panel. The panel closes only when focus is on the panel itself. If you're inside the artifact, press Escape until focus reaches the panel, which a screen reader announces as "Artifact panel" plus the artifact's title, and then press Escape once more. Focus goes back to where you opened the artifact, or to the message box. This applies to artifacts opened from a conversation, where the panel sits beside the chat.